Two to four weeks versus one to three days is the estimated gap between building a Zoom video interface from scratch and dropping in a finished one. The longer, high-effort figure applies to the raw Video SDK, where all the UI must be built; the shorter, low-effort figure applies to the Zoom Video SDK UI Toolkit. Between them, at 3-5 days and medium effort, sits the Meeting SDK for embedding Zoom Meetings. The estimates come from the pre-built video UI guide in the partner-built Zoom plugin for Claude.